**Q: I have a manuscript archive of about 700,000 words. Will that fit in a Claude model's 1M-token context window?**

That depends on the model's tokenizer, the component that splits text into tokens. On the current Claude tokenizer, introduced with Claude Opus 4.7, 1M tokens is roughly 555k words, or 2.5M Unicode characters. By that estimate, 700,000 words is too much for one context window.

Models before that tokenizer fit about 750k words in 1M tokens, so the same archive would come in under the estimate there, with little room to spare. You may also see 200k tokens equated with roughly 150k words, which is the same ratio as the 750k figure. All of these numbers are approximations.